Before signing up for Claude, think about which inbox you will still be able to open in the long term, and register with that one. The choice matters because swapping one address for another on an existing account is not currently possible: whatever you enter when you create the account stays as the Claude account's email address.